**Q: I have the `mem_...` ID of a memory I want gone. Is that all I need for the delete call?**

No, you also need the ID of the store it lives in. The Claude API's Delete a Memory endpoint (beta) has two path parameters, both strings:

- `memory_store_id` identifies the memory store holding the memory, and it looks like `memstore_...`.
- `memory_id` identifies the memory being deleted, and it looks like `mem_...`.

The store ID comes first in the path, followed by the memory ID: `DELETE /v1/memory_stores/{memory_store_id}/memories/{memory_id}`. The prefixes make the two easy to tell apart, since `memstore_` marks a store and `mem_` marks an individual memory.